Is anything still running? That is Ahmed's question after his Claude Code mod, which he uses while working on infrastructure scripts, printed `reload failed: <reason>` with no word about a previous version. He can find out by typing `/plugin` at the Claude Code prompt and reading the `mods active` line. If the mod's name appears there, its last working version remains loaded. If the name is missing, or no `mods active` line appears at all, no version of the mod is loaded. Because his terminal pane is narrow, he widens it first when the line cuts off names. Either way, he then corrects the error the reason describes and saves the change.